Mei-Ling had Claude Code poll her mobile app's build at 7 and 37 minutes past each hour. The checks keep arriving at 13 and 43, even while the session sits idle, so she considers shifting the schedule to cancel the lag.

Her session-scoped scheduled task, written `7,37 * * * *`, has evenly spaced runs 30 minutes apart. Claude Code's jitter, its deliberate start delay, is between 0 and 15 minutes for that gap, and hers is 6. A recurring task with equal gaps, such as hourly, daily or every 10 minutes, runs the same number of minutes late every time, idle session or not.

Picking another minute moves the run time, but a delay is still added on top. Uneven gaps behave differently: a task set for `:00` and `:15` each hour can be late by a different amount at each.